Developers porting model-discovery code from Python to TypeScript have no new method names to learn for the Claude Models API, the interface that returns live capability data on Claude models. Nor do they need to add paging logic, because iteration auto-paginates in both Anthropic SDKs. A lookup of a single model is still `models.retrieve` in the TypeScript SDK, and a walk across all models is still `models.list`.